`sendFile(file, userId)` is the chat client method in the Zoom Video SDK for Web that sends a file to a specific user. Awaiting it yields a function that cancels the upload when called. Progress is reported separately by the `chat-file-upload-progress` event, whose payload has `fileName`, `progress` (a percentage), `status` (such as `'success'` or `'fail'`) and `fileSize`.

```javascript
const file = document.getElementById('fileInput').files[0];
const userId = 12345;

const cancelFn = await chatClient.sendFile(file, userId);
// To cancel upload
// cancelFn();
```